At a concert-ticketing startup, the install that lets Claude check seat maps carries an identifier copied from a different connection. The engineer suspects the tokens and certificates were right all along and hopes to keep them.

A Claude Enterprise MCP tunnel install can keep them, skipping the credentials stage, when all three of these are true:

- The install's connect token appears on the correct tunnel's page.
- Its certificate authority (CA) fingerprint appears there too and isn't revoked.
- Setup never passed with another tunnel's setup token.

An Owner opens that page from **Organization settings > Tunnels** in claude.ai. If all three hold, the engineer moves from editing the ID to deploying it. If any one fails, she gets credentials for the correct tunnel first. Research preview tunnels follow this only on release 3.0.0 or later.